To export all of an organization's rows from Claude Academy, first check the Learners table for a search, course, or status filter and click "Clear all" if one is set. There's no need to page through the table, since the file takes all matching rows rather than just those visible. Switching among 30 days, 90 days, and All time won't alter it. This is how the CSV download in Org reports selects its rows.